**Q: Our sales team pitched a new AI idea this morning and wants to know if it's allowed. I'm new to AI governance work. How would the `ai-governance-legal` plugin help me sort it?**

Run use case triage, a command of the AI Governance Plugin in Anthropic's claude-for-legal repository. Its form is `/ai-governance-legal:use-case-triage [use case]`, for example:

```
/ai-governance-legal:use-case-triage "Sales team wants to use AI to score leads automatically"
```

The command classifies the use case against your team's registry as approved, conditional or never, and it flags missing assessments. The output gives you the risk tier, a registry match or gap, the required conditions, and whether an impact assessment is needed. Treat the result as a draft for attorney review: a lawyer verifies it and decides.